When a Claude Managed Agents client throws away its preview text and shows the finished message, it needs to be sure that nothing more will arrive for the same event. On a given stream connection nothing will, because the buffered (completed) event closes out delivery for its `id`. Nor will that connection announce the same `event_id` twice: there is never more than one `event_start` for it. This ordering guarantee of live previews underpins the accumulate-and-reconcile pattern, in which deltas are collected in a scratch buffer and replaced by the final event.